Match commentary for a chess tournament site is generated by Claude after every round. Failed jobs all return to one retry queue, including those sent with a mistyped key, so the queue mixes jobs that simply came too fast with jobs that need a person to fix the credentials.

Two exception classes in the Claude TypeScript SDK separate these cases. `Anthropic.RateLimitError` means the request was rate limited and should be retried later. `Anthropic.AuthenticationError` means the API key is invalid.

```typescript
try {
  const response = await client.messages.create({
    model: "claude-opus-5-6",
    max_tokens: 16000,
    messages,
  });
} catch (error) {
  if (error instanceof Anthropic.RateLimitError) {
    console.error("Rate limited - retry later");
  } else if (error instanceof Anthropic.AuthenticationError) {
    console.error("Invalid API key");
  } else if (error instanceof Anthropic.APIError) {
    console.error(`API error ${error.status}:`, error.message);
  }
}
```

The site can requeue jobs from the first branch and alert an administrator from the second. Both classes extend `Anthropic.APIError`, which is why the general check comes after them.